# Design Note: One Venue for MCP Authorization Work

The structure of the Model Context Protocol (MCP) Authorization Interest Group can be traced through three dates. The initial charter was dated 2026-06-02. On 2026-08-17 a re-charter made the group the single venue and channel for authorization work, turned its calls agenda-driven, brought feedback on SEPs (proposals in MCP's SEP process) into scope, and folded in both the `#auth-wg-*` Discord channels and the Enterprise-Managed Authorization IG. On 2026-11-10 the statements on SEP sponsorship were changed to defer to the SEP guidelines.

Four of the absorbed channels were not active at consolidation. `#auth-wg-client-registration`, `#auth-wg-mixup-protection` and `#auth-wg-profiles` had completed, and `#auth-wg-improve-devx` was dormant. All four are archived as read-only. The profiles work carries on in the DPoP and Workload Identity Federation threads of `#auth-ig`, and the other three topics get `#auth-ig` threads when needed.

Under the current design, a new topic does not receive its own sub-group, channel or meeting series. Contributors with an existing separate meeting can keep it and bring the results to the call as agenda slots. Proposing a Working Group through the standard process remains possible for a deliverable that genuinely needs its own decision rights, though this is the exception.

What the group produces is drafts and demos: authorization SEPs and ext-auth extension specifications with recorded feedback, reference implementations, conformance scenarios, interoperability and deployment reports, and published notes. It succeeds when cross-topic feedback is already built into proposals by Core Maintainer review, and when shipped extensions collect independent, interoperable implementations.

Paul Carleton (Anthropic), Darin McAdams (Amazon) and Aaron Parecki (Okta) serve as the initial facilitators.